The import specifier convention is one item that the Claude Code Migration Kit's `RULEBOOK.md` template lists among its naming and output path rules. An import specifier is the string that names the module being imported, and the convention depends on the target language's module system. The template's example is TypeScript's nodenext, which requires `./mod.js` specifiers for `.ts` files. Its advice on the convention is to "decide once or every implementer rediscovers it."